**Why input tokens stay high after an agent finishes with a file**

An agent on the Claude API reads a long document on turn one, takes its notes and moves on, yet that document still counts as input on turn five. Tool output stays in the conversation and adds to the input-token budget on each later turn. Keeping it word for word is often wasteful when the tool is re-callable, as with file reads, API queries and search, because a fresh call can retrieve it. The pieces that accumulate this way are `tool_result` blocks.